Six platform client classes in the Anthropic Ruby SDK reach Claude through cloud providers:

- `Anthropic::VertexClient`: Claude Models on Google Cloud (Google managed).
- `Anthropic::GoogleCloudClient`: Claude Models on Google Cloud (Anthropic managed), in beta.
- `Anthropic::BedrockMantleClient`: Amazon Bedrock, `bedrock-mantle` endpoint.
- `Anthropic::BedrockClient`: Amazon Bedrock, `bedrock-runtime` endpoint.
- `Anthropic::AWSClient`: Claude Platform on AWS, in beta.
- `Anthropic::FoundryClient`: Microsoft Foundry.

Google Cloud and Amazon Bedrock each have two classes, so the name of the cloud alone does not settle which one to use.